# Walkthrough: one Claude for Outlook turn as the collector sees it

An organization runs a custom OpenTelemetry collector for Claude for M365 in a standard setup, one not delivered by an administrator-managed settings document. A user in Claude for Outlook uploads a file, asks Claude to draft a meeting invitation from it, and later decides not to send the draft.

**The upload.** Each uploaded file has a span of its own. It is not part of the turn's tree.

**The turn.** The add-in produces a tree of spans for the prompt, the model calls, the tool executions, and any context compaction.

**A connector lookup.** If Claude calls a tool from an MCP connector, the span does not show the connector-specific tool name. It shows the literal `mcp_tool`. A name that is neither an MCP connector tool nor one of the add-in's own tools is recorded as `unknown_tool`.

**The invitation.** The draft is a tool input, so its title, attendees, time, location, and body can reach the collector. A drafted email would be handled alike, with its body and any recipients and subject that Claude set.

**A saved note.** Notes that Claude writes to its scratchpad are tool inputs too. The add-in keeps them on the user's device for later conversations, and they can contain other people's names and email addresses.

**The unsent draft.** The add-in records a tool input when the tool starts and sends it when the tool's span ends. The invitation therefore reaches the collector although the user never sent it, and the same holds when a user declines a change. Had the task pane closed while the tool was running, the add-in would have tried to send the span, with no `tool.success` on the span or its log record.